**Picking candidates for an itinerary-writing bake-off**

A hiking tour operator wants to compare several newer Claude models on writing itineraries. Every candidate must be able to use the company's packaged trail-grading guide, or the comparison is unfair.

The guide is an Agent Skill, a reusable package of instructions, metadata, and optional resources. These 5-series models support Agent Skills:

| Family | Model IDs |
| --- | --- |
| Fable | `claude-fable-5-2`, `claude-fable-5-1`, `claude-fable-5` |
| Mythos | `claude-mythos-5-2`, `claude-mythos-5-1`, `claude-mythos-5` |
| Opus | `claude-opus-5-6`, `claude-opus-5-5`, `claude-opus-5` |
| Sonnet | `claude-sonnet-5-6`, `claude-sonnet-5-5`, `claude-sonnet-5` |
| Haiku | `claude-haiku-5-5` |

`claude-mythos-preview` supports Agent Skills as well. The developer can draw one candidate from each family, for example `claude-fable-5-2`, `claude-mythos-5-2`, `claude-opus-5-6`, `claude-sonnet-5-6`, and `claude-haiku-5-5`, and give all five the same trail-grading Skill.